Going from raw scholarly identifiers to a bibliography ready for export can take a single prompt. The assistant calls `resolveIdentifier` to obtain metadata, then `formatCitation` to style the citations, then `exportCitation` to produce the export, and each tool accepts a whole batch of identifiers. This end-to-end chain, described as 'raw IDs → exportable bibliography', is a workflow of Scholar Sidekick, an MCP plugin listed in the Claude marketplace.